# Five labels you meet when a workspace leaves EFS customer-owned storage

Enterprise Frontier Safeguards (EFS), in beta, offers customer-owned storage, which keeps a workspace's Sealed Safety Data in a bucket in your own cloud account. The labels below come up when you stop using that bucket.

**Sealed Safety Data storage.** The Claude Console setting where you can point a workspace at a different bucket. That is one of up to three destinations for a departing workspace. Talk to your Anthropic account team before you select another bucket.

**Anthropic managed.** A card in the Claude Console and the second destination. Selecting it takes the workspace off EFS, and it can turn Anthropic Human Review back on.

**Legacy ZDR.** A card for Legacy Zero Data Retention, available as the third destination only if the Console lists it. This card also ends the workspace's use of EFS. On Claude Models on Google Cloud (Anthropic managed), you return to EFS afterward by creating a new workspace on the **Enterprise Frontier Safeguards** card.

**`internal`.** The type that the Admin API accepts for a workspace's storage fields when you detach a bucket. With `safeguards_storage` on `internal`, the workspace is out of EFS. After the change takes effect, its new Sealed Safety Data is sent to Anthropic-managed storage, except when the workspace returns to Legacy ZDR. When `transcripts_storage` is `internal` as well, that workspace delivers no more Transcripts or Safety Case files to your bucket.

**Draining (`draining`).** The status that a bucket takes on once the last workspace has been detached through the Admin API. Treat it as a statement about workspace settings and not as proof that writes are over: it can appear early, and it carries no end date.